**We're moving our self-hosted Claude Managed Agents secret store from AWS to Azure Key Vault. Do I just change `secret_store.region` to an Azure region?**

No. `secret_store.region` (`CMA_SECRET_STORE__REGION`) is the AWS Region and belongs to `aws_secrets_manager` only, where it is required. Azure has a different required setting, `secret_store.vault_url` (`CMA_SECRET_STORE__VAULT_URL`), which is the key vault's URL:

```yaml
secret_store:
  type: azure_key_vault
  prefix: cma-
  vault_url: https://my-vault.vault.azure.net
```

Note the prefix as well: it must end with `-` for Azure, whereas AWS needs `/`. The third cloud option follows the same pattern. `gcp_secret_manager` requires `secret_store.project` (`CMA_SECRET_STORE__PROJECT`), the ID of the Google Cloud project that holds the secrets.